A product marketer is filling in the small file that identifies her team's Claude add-on. She wonders which entries are mandatory, whether "Launch Kit" is an acceptable title, and what number a first release gets.

That file is the manifest of a Claude Cowork plugin, located at `.claude-plugin/plugin.json`. The create-cowork-plugin skill in Anthropic's knowledge-work-plugins repository says the minimal required field is `name`. Its template includes a few more:

```json
{
  "name": "plugin-name",
  "version": "0.1.0",
  "description": "Brief explanation of plugin purpose",
  "author": {
    "name": "Author Name"
  }
}
```

The name must be kebab-case: lowercase with hyphens, no spaces or special characters. "Launch Kit" therefore becomes `launch-kit`. The version follows semver format, MAJOR.MINOR.PATCH, and starts at `0.1.0`. If she wants to add more, `homepage`, `repository`, `license` and `keywords` are optional fields.